**Seconds saved: a workload-specific number**

Seconds saved, the size of a Claude API latency lever's effect, is not a fixed property of the lever. It depends on the model, the workload, traffic load, time of day and the network. Only the direction of the effect is known ahead of time. Where general advice and a specific method point different ways, the disagreement should be stated openly and settled by the eval, a test on the workload in question.